`org_work_across_apps_enabled` and `org_work_across_apps_disabled` are Compliance API activity types that record the organization's "Let Claude work across apps" setting being turned on and turned off. `org_office_agents_otlp_settings_updated` is another type in the same `GET /v1/compliance/activities` feed, and it means the organization's Office agents OpenTelemetry monitoring export settings were updated.